A contractor named Tomas is scripting a nightly snapshot of what is enforced in his client's Claude organization. He has been handed a key and needs to know where it goes in the request. The example call for Get effective organization settings, an endpoint of Anthropic's Compliance API, passes a Compliance API key as a bearer token in the `Authorization` header:

```bash
curl https://api.anthropic.com/v1/compliance/organizations/$ORGANIZATION_ID/settings \
    -H 'anthropic-version: 2026-10-21' \
    -H "Authorization: Bearer $ANTHROPIC_COMPLIANCE_API_KEY"
```

Tomas stores the key in the environment variable `ANTHROPIC_COMPLIANCE_API_KEY`. The double quotes around that header let the shell insert the value after the word `Bearer`. The key also determines what he can read, because an organization outside the key's organization hierarchy returns 404.